**Q: My agent needs our codebase, a few spreadsheets and its saved memory every time it runs. I'm setting it up as a Claude Managed Agents deployment. How do I get all of that in front of it?**

List them in the optional `resources` array when you call the beta `POST /v1/deployments` endpoint. The entries are mounted into the container of each session that the deployment creates, with a maximum of 500 entries. Three types exist: `github_repository` for a GitHub repo, `file` for something uploaded through the Files API, and `memory_store` for a memory store. They can share one array:

```json
"resources": [
  {"type": "github_repository", "url": "https://github.com/example/app"},
  {"type": "file", "file_id": "YOUR_FILE_ID"},
  {"type": "memory_store", "memory_store_id": "memstore_abc123"}
]
```

A private repository also needs an `authorization_token`.